**Our users upload spreadsheets halfway through a conversation with the agent. Can an open Claude Managed Agents session take a file then, and can we take it back off afterwards? We're on PHP.**

Yes to both. Mounting at creation is only one route; the beta `sessions->resources` client also changes an open session. `add()` attaches an uploaded file and returns a resource whose ID starts with `sesrsc_`. That resource ID, not the file ID, is what `delete()` needs:

```php
$resource = $client->beta->sessions->resources->add(
    $session->id,
    type: 'file',
    fileID: $file->id,
);

// Later, detach it
$client->beta->sessions->resources->delete($resource->id, sessionID: $session->id);
```

The argument layout differs between the two: `add()` takes the session ID first, whereas `delete()` leads with the resource ID and names the session through `sessionID:`.